A session without its volume can still continue in self-hosted Claude Managed Agents on Docker Compose, but it resumes with much less. The volume is the per-session storage behind `/workspace`. After the stack has removed it, the continuing session receives new clones of its Git repositories and none of its other files.